**Surely every entry in one Access Transparency log uses the same format? Otherwise how would a verifier know what to hash?**

A single log can mix formats. In the Access Transparency transparency log (beta), each event becomes a leaf entry, and the first byte of that entry is its leaf version. The version identifies which set of fields the leaf commits to, and your log may hold leaves of several versions. A verifier copes by rebuilding the candidate entries for an event and accepting the event when its inclusion proof matches one of them, so you never have to know which version a given leaf has. Your one obligation is to run a release of `axt-verify`, Anthropic's open-source verifier, that rebuilds the newest version your log writes.